An engineering manager gave all her developers a seat on the company's usage-based Claude Enterprise plan and assumed their daily work was now paid for. Then finance asked her about further charges that grew with activity. Those charges are expected. The Enterprise seat fee gives each person access to Claude on web, desktop and mobile, plus Claude Code and Cowork, but it doesn't include any usage. Every token the team consumes, meaning each unit of usage that the API rates price, is billed separately at standard API rates. To explain the bill, she can treat the seat fee as the cost of access and the remainder as consumption. Rates are set per model, and the current figures are on Anthropic's API pricing page, which is where she should look when estimating her team's costs.